It is Rafael's start date, according to the email from his company's Claude Enterprise admin, but the procurement specialist still sees chat and Cowork as separate choices. He begins searching for a download and drafting a software request to IT. Neither is the first step. Employees have nothing to install to get unified Claude, the version of the experience in which chat and Cowork are one.

A user who doesn't see the new experience on their start date should refresh the Claude app. Rafael can also recheck which date is his, because a staged rollout gives a pilot group or team one date and everyone else a later one.

Unified Claude won't appear yet for organizations using zero data retention for Claude Code, the HIPAA-ready configuration, or customer-managed encryption keys, as it isn't available to them.